Honk came up in the Office Hours interview with Spotify when Boris Cherny, Creator of Claude Code at Anthropic, asked Niklas Gustavsson about infrastructure that Spotify had built. Cherny noted that the company had built Honk and had built background agents on the Claude Agent SDK. He traced a line from the earliest days of experimenting with models through those two efforts and asked what about the culture or the people led to it.